**Q: What is Informatica Data Exploration? I saw it while browsing Claude plugins.**

Informatica Data Exploration is a plugin listed in the Claude marketplace on claude.com, where it can be added with an "Add to Claude" link. Technically it is an MCP server, and its listing describes it as a "domain-agent MCP", meaning it exposes one specialized agent. Its domain is data exploration and MDM (master data management) entity discovery in IDMC, Informatica's platform. In practice, an AI agent connected to it can look into what datasets contain and find mastered entities held in IDMC. The work is done by Informatica's CLAIRE data-exploration agent, which the server wraps.